DCF Model Builder, the dcf-model skill in Anthropic's anthropics/financial-services GitHub repository, gives Claude three guidelines for the projection period of a discounted cash flow model, meaning the number of years that are forecast explicitly. Five years is the standard for most analyses. A window of 7-10 years is meant for high-growth companies with a longer runway. Three years is the suggested length for mature, stable businesses.